One start of Claude's virtual machine yields no more than one record about the install of an endpoint detection and response (EDR) sensor, and Claude Desktop has only two events for it. If the VM says `install.sh` finished with exit code 0 and the app accepts the report, the record has severity `info` and the name `lam_vm_edr_extension_install_completed`. Every other ending is sent at severity `error` as `lam_vm_edr_extension_install_failed`. A problem that persists is reported again on each later start, so a collector can hold many failed records for one cause.